# Starting Claude's answer for it

To constrain how a reply begins, a developer using the Claude Messages API can write its opening words and place them last in `messages` under the `assistant` role. For a multiple-choice question, the closing message could look like this, and the response picks up right after the parenthesis:

```json
{"role": "assistant", "content": "The best answer is ("}
```

This is called prefill. Not every model allows it, and a 400 error comes back when a message is created this way on a model that lacks prefill support.